**Decision guide: when a PDF will not cooperate in the research-agent PDF skill**

The research-agent demo in Anthropic's GitHub repository anthropics/claude-agent-sdk-demos is a multi-agent research system that produces PDF reports. Its PDF skill includes an advanced reference, `research-agent/.claude/skills/pdf/REFERENCE.md`, whose troubleshooting notes pair three common problems with three remedies. The symptom decides which tool to reach for.

**Is the file password-protected?** Use the Python library pypdf. Open the file with `PdfReader`, test the `is_encrypted` attribute, and call `decrypt` only when that test is true. The whole attempt sits in a `try` block, so an exception produces a printed message.

```python
from pypdf import PdfReader

try:
    reader = PdfReader("encrypted.pdf")
    if reader.is_encrypted:
        reader.decrypt("password")
except Exception as e:
    print(f"Failed to decrypt: {e}")
```

**Is the file corrupted?** Move from Python to the shell and use the command-line tool qpdf for the repair. The reference gives two commands in this order:

```bash
qpdf --check corrupted.pdf
qpdf --replace-input corrupted.pdf
```

**Is text extraction failing on a scanned PDF?** Fall back to OCR, or optical character recognition, which reads text from images of pages. Two Python libraries are involved, `pytesseract` and `pdf2image`, brought in with these imports:

```python
import pytesseract
from pdf2image import convert_from_path
```

In short form, REFERENCE.md assigns pypdf to encrypted files, qpdf to corrupted files, and the pair of pytesseract and pdf2image to scanned files. Two of the three remedies are Python code, and the qpdf repair is the only one run as shell commands.